Access Transparency events on Claude Platform, which record Anthropic personnel accessing an organization's covered content, are tamper-evident. The mechanism is the organization's transparency log, a beta feature. Once that log has been created, each event recorded from then on is also committed to it. The log is signed and append-only, and the organization can verify it independently of Anthropic's serving systems.